To be thorough, the maker of a Claude-powered flowchart tool records each result three ways in his eval: as SVG code in the reply, as a saved attachment, and as a screenshot file. He then notices that the button for previewing the code block has vanished from those replies.

That behavior is intended in the claude-api skill's full eval viewer (`build-report.mjs`). Fenced `html`, `svg` and `json` blocks inside an assistant turn's `content` automatically get a "> Render" toggle, but the viewer suppresses the toggle on any turn that already has attachments. The format follows a rule of one slot per artifact: the output goes into `Turn.attachments` once, as the single source, and the viewer renders it from there. He can drop the screenshot file and stop relying on the fenced block. The lite report renders no artifacts at all.